The head of a small in-house legal team has just made her decision on the last in a queue of suggested playbook changes. She wants a recap to tell her paralegals what is different, and she wonders what becomes of the list she worked through.

The final step of the `review-proposals` skill answers both points. The skill belongs to Anthropic's Commercial Counsel plugin (`commercial-legal` in the anthropics/claude-for-legal repository) and steps an attorney through pending proposals from the playbook-monitor agent, each with the options Accept, Reject, Edit and Defer. After all proposals are resolved, it tells Claude to do two things in order: show a summary of what changed, and then archive the proposals file. The summary is her recap. It comes at the end of the review that she started with `/commercial-legal:review-proposals`.